Experimenting with different models is one purpose of the end-to-end evaluation in Anthropic's claude-cookbooks Retrieval Augmented Generation (RAG) cookbook. In the notebook `guide.ipynb`, the model was Claude Haiku, run with default sampling settings. Trying other models calls for a tool that connects to many LLMs across different platforms, and the cookbook uses Promptfoo, whose providers supply those connections.